**Q: I've got two Claude Code sessions going, and the first one just found something the second one needs to know about. Am I stuck copying and pasting between them?**

You can skip the copying. Ask Claude in the first session, the one that has the finding, to send it to the other session. Claude delivers it with cross-session messaging, the Claude Code feature that passes a message from one of your sessions to another.

It's meant for sessions you run yourself that need each other's findings in the middle of a task. For instance, one session can warn another that a change it just made breaks what the other is building on.